# Worked example: restarting a Docker Compose stack after a restore

An operator of a self-hosted Claude Managed Agents server on Docker Compose has to restore a backup while keeping several agents paused. The team rotated the encryption key and replaced the server API key after that backup. The stack uses `docker-compose.scale.yml`.

She follows the restore procedure and stops ahead of its "Start the old server" step. Because of the rotation, she gives the server both encryption keys. Next she sets `CMA_SERVER__API_KEY` to the new key in the `.env` file of the release that she is starting. Without that edit, the old API key would work again.

Compose hands `ANTHROPIC_API_KEY`, `ANTHROPIC_AUTH_TOKEN`, and `ANTHROPIC_BASE_URL` to the `cma-server` service, so she opens a terminal where none of them is set and exports `COMPOSE_FILE` there, as she had for the stack. She starts `cma-server` and the load balancer `lb`, not the whole stack.

After pausing the agents again, repeating the other lost actions, and copying session files, she protects the volumes. She notes her usual `CMA_SANDBOX_WORKSPACE_KEEP` value and writes this into the starting release's `.env`, which had no such line:

```
CMA_SANDBOX_WORKSPACE_KEEP=0
```

Idle sessions could otherwise lose `/workspace` at the start. Had the variable been exported in a terminal, it would override `.env`, so she would note the exported value and unset it in this terminal.

She starts her workers, then runs this from the same terminal:

```bash
docker compose up --build -d
```

She avoids `docker compose start`, which keeps the old value. On Kubernetes, the equivalent is `helm upgrade` on each release of the sandbox chart.